**Q: I've been running Claude Code in auto mode and got a manual prompt for an edit to a totally ordinary-looking file. It happens to be a symlink. Shouldn't the classifier have handled it?**

Look at where the link points. Claude Code has a symlink check that resolves the path of a write. If the write resolves to a protected path (a location holding repository state or Claude's configuration, such as `.git` or `.bashrc`) and the path Claude requested isn't itself protected, Claude Code prompts you instead of routing the write to the classifier.

This rule applies in the permission modes that route protected-path writes to the classifier, the model that reviews actions in your place. Those are `auto` mode and, when the classifier reviews commands during planning, `plan` mode.